**Checking and reversing Claude's edits to a workbook**

A user who wants a deeper understanding of a spreadsheet change has one tool before the edit and one after it. Beforehand, the user can have Claude lay out its reasoning. Afterward, pressing Cmd+Z or Ctrl+Z rolls back most actions, though not necessarily all of them, when something seems off. Both apply to Claude for Excel, the sidebar included with any paid plan.